A payer-rules question that Claude Tag lacks confidence in gets passed to a human expert at Medallion, and the expert's reply then informs later answers on related topics. Claude Tag is Claude working as a teammate in Slack, in beta as of September 14, 2026. The account comes from a company executive, who put it this way: "When it isn't confident, it tags in the right expert, and their response becomes the basis for future answers on related topics." The speaker is Medallion's CTO, Armaan Sarkar.